`GET /work-item` is the `cma-dispatcher` route (anthropics/anthropic-cli) that a sandbox pod's `fetch` container calls to collect its CMA work item. The dispatcher acks the item only after that call succeeds, and it stamps `anthropic.com/last-active` on the claim. When the pod never asks within the handoff wait (`-handoff-wait`, `120s` by default), the dispatcher drops the work item and leaves it for the queue to redeliver. The poll's reclaim window is twice the handoff wait, and a redelivered item whose pod still holds it is acked at once.